An engineer at a travel booking company runs a fare-lookup MCP server at `/mcp`. The same process, on the same host and port, also serves a debug console at another path. He plans to tell Claude only about `/mcp` and assumes that the console stays out of reach.

A Claude Enterprise MCP tunnel doesn't narrow access that way. A route maps a name to an internal URL of the form `scheme://host:port`, with no path. It exposes each path on that host and port to Claude and to any process that can reach the tunnel stack's proxy. With a route such as this one, everything on port 8080 of that host is exposed:

```yaml
docs: http://docs-mcp.example.corp:8080
```

Before adding the fare-lookup route, he lists what the host and port serve and moves the debug console to a different port.